**Q: Writing an error handler for the Compliance API. How do I separate "the key itself is bad" from "the key isn't allowed to do this"?**

Branch on the HTTP status and `error.type`. A 401 Unauthorized with type `authentication_error` means the request carried a Compliance Access Key (`sk-ant-api01-...`) or an Admin API key (`sk-ant-admin01-...`) that does not authenticate: it is unrecognized, deactivated, or expired. A 403 Forbidden with type `permission_error` is what a valid key with the wrong scopes gets.

Retrying unchanged fixes neither. After a 401, re-enable or replace the key. After a scope 403, create a key that carries the missing scope or switch to the right key type. Avoid matching on message strings, since Anthropic might reword them; status codes and type values are part of the API contract.